A rating of 10 on a test gap means the gap is critical and the test must be added. That number is the top of a 1-10 scale used to rate missing test coverage during pull request review. The scale appears among the confidence scores described for Anthropic's PR Review Toolkit plugin, and the agent that applies it to test gaps is `pr-test-analyzer`.